A ski resort's lift-status chatbot goes dark when the season ends, and the engineer on duty is writing a checklist for removing the keyless access its pipeline had to Claude. Her draft starts with the bot's machine identity, which is the wrong end.

That access is a Workload Identity Federation (WIF) setup with three parts: a service account (the non-human identity), a federation issuer (the registered OIDC identity provider) and a federation rule binding the two. The Claude Admin API answers `400` to a request that archives the issuer or the service account while a live rule still references it. The rule therefore goes first. In the Python SDK, with an `org:admin` OAuth token in `ANTHROPIC_AUTH_TOKEN`:

```python
client = anthropic.Anthropic()

client.organization.federation.rules.archive("fdrl_01ABCDEFabcdef0123456789XY")
client.organization.federation.issuers.archive("fdis_01ABCDEFabcdef0123456789XY")
client.organization.service_accounts.archive("svac_01ABCDEFabcdef0123456789XY")
```

Any other live rule that references the same issuer or account must be archived beforehand too.